"How many of my reps use it" is answered per team with the Common Room metrics `repsActive` and `repCount` and `groupBy: []`; since there is no per-rep grouping, `memberIds` narrows the query to one rep. Which plays the team worked is a separate question, answered with up to 10 rows of `records` by `["segment"]`, filtered to `repMetrics: ["recordsActioned"]` and sorted descending, with the top 3 then split by rep. Work done outside any play appears under a null segment. Both recipes are in the Common Room plugin's manager-report skill.